**Worked example: a gardening assistant answers its first question with Claude**

Suppose a Swift app for home gardeners already asks Apple's on-device model short questions through `LanguageModelSession`, and the developer wants Claude to write a season-long planting plan. Claude for Foundation Models, a Swift package in beta that targets the OS 27 betas, supports this without a second networking layer.

*Step 1: declare the dependency.* In `Package.swift`:

```swift
dependencies: [
  .package(url: "https://github.com/anthropics/ClaudeForFoundationModels.git", from: "0.1.0")
]
```

Xcode users can instead choose **File** > **Add Package Dependencies…** and paste that repository URL. Either way, `ClaudeForFoundationModels` then has to be listed among the app target's dependencies.

*Step 2: build the model and the session.* Both modules are imported, and `ClaudeLanguageModel`, the package's entry point, is handed to the session:

```swift
import FoundationModels
import ClaudeForFoundationModels

let model = ClaudeLanguageModel(
  name: .sonnet5,
  auth: .apiKey(ProcessInfo.processInfo.environment["ANTHROPIC_API_KEY"] ?? "")
)

let session = LanguageModelSession(model: model)
let response = try await session.respond(to: "Plan a spring-to-autumn vegetable garden for a small balcony.")
print(response.content)
```

The generated text is in `response.content`. The `.apiKey` credential shown here is for development.

*Step 3: notice what stayed the same.* The package makes Claude conform to `LanguageModel`, the protocol that Apple's Foundation Models framework defines for models. That conformance is why the session type is the one the app already used. Calls to `respond(to:)` behave as they do with the on-device model, and so do streaming, guided generation and tool calling.

*Step 4: keep both models.* Adding Claude does not replace Apple's model. The choice belongs to the app and is made per session through the `model:` argument, so the planting planner can get a Claude session while the quick-tips screen keeps a session backed by the on-device model.